**If Claude for Manufacturing's data-consolidate skill tags our operation hours `probable_standard`, that proves our ERP is backflushing them, doesn't it?**

No. The skill describes the flag as "Probable, not proven." It comes from the backflush check, which marks rows whose run hours per unit sit within 1% of the routing's run standard, or within about 1% of other closed work orders for the same part and operation. The flag says the numbers look posted rather than measured, and the plant may know otherwise. The report names what would settle the question: the operation's labor tickets, or the ERP's backflush setting for that work center.